**Q: Our company runs Claude Desktop against our own gateway, and we configure it in the Enterprise Admin Console. Can the same console control Claude Code when developers use it from the command line?**

Yes. For Claude Desktop third-party (3P) organizations, the Enterprise Admin Console can administer settings for Claude Code both in the terminal and in VS Code. Each developer signs in to your organization from Claude Code. Claude Code then applies your console settings as managed settings, which the developer's own settings files can't override, and it sends model requests to the provider or gateway saved on the console's **Connection** page.

Developers need Claude Code 2.1.336 or later. The console's settings don't reach a developer who skips the sign-in or uses other credentials.